**Sending Office add-in requests through LiteLLM, Portkey, or Kong**

An organization that runs a gateway such as Kong, Portkey, or LiteLLM can have Claude's Office add-ins send their requests to that gateway, which passes them to the organization's chosen provider. Claude Code follows the same pattern. The IT team supplies the gateway's URL along with an API token, and both are required. Among the connection paths of Claude for M365, this option is named LLM gateway.